**Note to a new teammate on tuning our document-processing agent**

You asked why I held back your prompt edit. Our agent runs on Claude Managed Agents (beta) with dynamic workflows: it writes a workflow, and a run executes that workflow in phases across several threads. You wanted last night's run to be cheaper, and you went from the event log straight to a fix.

The log tempted you because one phase clearly started late. Timings tell us when phases and threads ran, and they leave out what the workflow had them waiting on. That gap matters even when the fix is in our client code.

Whether the goal is quality, cost or speed, we take a finished run in this order:

1. Read what needs no paid turn: the phases in `workflow_run.created`, each thread's first input, and the `system` prompt of any agent that the workflow defined.
2. Read the workflow that this run used. The Claude API has no endpoint or stream that returns it, so we ask the agent that wrote it. That is a paid turn in the session, so get the session owner's approval.
3. Edit the agent or the client.

If step 2 is declined or impossible, make the change anyway and label it as an inference from the run's events and threads. If someone hands you an exact edit, apply it, mention that the workflow is unread, and offer to read it.

Three other moments justify the paid turn: the first run after a change to the agent's system prompt, a phase that is open while no thread is created, and results that differ between runs. You don't need the workflow to follow a run or to report its result or cost.